Typing suggestions in an email client must appear while the user is still composing, yet the prototype on Claude Opus 5.6 feels sluggish for that job.

Comparative latency ratings show which models to test next. Claude Haiku 5.5 is rated fastest, Claude Sonnet 5.6 is rated fast, and Claude Opus 5.6 and Claude Fable 5.2 are both rated moderate. Moving to Fable 5.2 would therefore stay in the same band, while Sonnet 5.6 or Haiku 5.5 would move to a quicker one.

The ratings are relative to the current lineup and are not response times. Actual latency depends on prompt length, output length and thinking effort, the parameter that steers how much the model thinks. The developer should measure each candidate with real email prompts and treat those three factors as variables too.